**Claude won't touch my workbook, but I'm pretty sure its label isn't one of the blocked ones. What else could cause this?**

An unreadable label produces the same result as a blocked one. On Enterprise plans, an organization can block Microsoft Purview sensitivity labels in Claude. When that blocking is turned on, Claude for Excel (the Excel add-in) declines workbooks that carry a blocked label. It also declines any workbook whose label it cannot read. So with blocking enabled, a workbook does not need a blocked label to be refused: if Claude can't determine what the label is, it does not work with the file. This rule applies when your Enterprise organization has label blocking switched on.